# Translation exercise: rewrite a C# call to Claude on Amazon Bedrock in Go

A catalog service that calls Claude Opus 4.6 on Amazon Bedrock's `bedrock-runtime` endpoint is moving from C# to Go. The original uses Anthropic's C# SDK:

```csharp
using Anthropic.Bedrock;
using Anthropic.Models.Messages;

AnthropicBedrockClient client = new(
    await AnthropicBedrockCredentialsHelper.FromEnv()
    ?? throw new InvalidOperationException("AWS credentials not configured.")
);

var response = await client.Messages.Create(new MessageCreateParams
{
    Model = "global.anthropic.claude-opus-4-6-v1",
    MaxTokens = 256,
    Messages = [new() { Role = Role.User, Content = "Hello, world" }],
});
```

Here is the Go version, which imports `github.com/anthropics/anthropic-sdk-go` and its `bedrock` subpackage:

```go
client := anthropic.NewClient(
	bedrock.WithLoadDefaultConfig(context.Background()),
)

message, err := client.Messages.New(context.Background(), anthropic.MessageNewParams{
	Model:     "global.anthropic.claude-opus-4-6-v1",
	MaxTokens: 256,
	Messages: []anthropic.MessageParam{
		anthropic.NewUserMessage(anthropic.NewTextBlock("Hello, world")),
	},
})
if err != nil {
	panic(err)
}
fmt.Println(message.Content)
```

**What changed.** C# has a dedicated class, `AnthropicBedrockClient`, fed by a credentials helper. Go passes an option to `anthropic.NewClient`, and that option uses the default AWS credential provider chain. `Messages.Create` becomes `Messages.New`, `MessageCreateParams` becomes `anthropic.MessageNewParams`, and the reply arrives in `message.Content`.

**What stayed.** The model string is an inference profile ID: the routing prefix `global` joined by a period to the base model ID. If the Go service will run in another region, check that the ID is callable there with `aws bedrock list-inference-profiles --region us-west-2`, substituting that region's name.

**One trap.** The latest SDK version sends API version `2026-10-21` by default. Claude Opus 4.6, like every model numbered 4.6 or lower, doesn't support it on Bedrock and can answer with a 400 error. Install the last major SDK version before `2026-10-21` and pin it.